**Button CSS and the sample `<a>` element: the two pieces**

Button CSS and an `<a class="claude-button">` element together make a Claude button on a web page for Claude Platform OAuth (beta). Button CSS is a `<style>` block, and its place is the page's `<head>`. If a Content Security Policy disallows inline styles, its rules go in the site's style sheet instead. The anchor holds the logo and the words, and it is written wherever the button should show.

```html
<head>
  <style>
    /* Button CSS rules */
  </style>
</head>
<body>
  <a class="claude-button" href="/auth/claude">
    <!-- Claude logo SVG -->
    Sign in with Claude
  </a>
</body>
```